**I thought tag-based cost reports for Claude Enterprise only counted activity inside projects. Has that changed?**

It changed on December 16, 2026. From that date, the Usage and Cost Analytics API could break down usage and cost by tag, such as a cost code, across projects and also across the chats and sessions outside them. A report grouped by cost code is therefore no longer confined to project activity. Two conditions applied at launch: the breakdown was in beta, and it was for eligible Claude Enterprise organizations only. The guide "Include chat and session tags in a report" shows how to request it.